An unanticipated adverse device effect, defined at 21 CFR 812.3(s), could fall within the definition of an unanticipated problem for device protocols, according to the template in Anthropic's clinical-trial-protocol skill. The term covers any serious adverse effect on health or safety, or any life-threatening problem or death, caused by or associated with a device, if not previously identified in nature, severity or degree of incidence in the investigational plan or application (including a supplementary plan or application). It also covers any other unanticipated serious problem associated with a device that relates to the rights, safety or welfare of subjects.